**Small effort for chores people repeat**

Rafael runs IT for a property-management office and has one free afternoon to improve the company's Model Context Protocol (MCP) server. Staff do the same few things with Claude every day: condensing tenant email threads, drafting answers, and making sense of error messages.

The resources and prompts reference in Anthropic's `build-mcp-server` skill recommends prompts for this pattern. An MCP prompt is a parameterized message template that the host shows as a slash command or menu item. The reference says to use prompts for canned workflows that users run repeatedly, and its examples are `/summarize-thread`, `/draft-reply` and `/explain-error`. It describes them as "Near-zero code, high UX leverage." A prompt's handler only builds a message.

Rafael's three daily chores line up with those three examples, so he can add one prompt for each.